**Silent Embeds and Rejected Calls: Two Failure Patterns in Zoom Phone Integrations**

The Zoom Plugin is a partner-built Claude plugin for planning, building and debugging Zoom integrations, kept in the anthropics/knowledge-work-plugins GitHub repository. Among its skills is a Zoom Phone troubleshooting guide, stored at skills/phone/troubleshooting/common-issues.md. The guide treats five recurring problems: Smart Embed event listeners that stay silent, 401/403 API failures after OAuth, data fields that disappear after migration, URI launches that behave inconsistently, and call handling API patches that fail. Each problem comes with a short list of checks. The first two problems show different ways an integration can break, one with no signal at all and one with an explicit error code.

In the silent case, an app embeds Zoom Phone through Smart Embed, which runs in an iframe, and the app's event listener receives nothing. The guide directs attention to four places. The iframe should be loaded from `https://applications.zoom.us`. The `onZoomPhoneIframeApiReady` sequence has to be respected. The origin checks applied to `postMessage` traffic must be correct. Finally, approved domains need to be configured in the Zoom Phone Smart Embed app settings.

In the explicit case, OAuth authorization succeeds, yet Zoom Phone API calls come back with status 401 or 403. Here the guide lists three checks. The first concerns scopes, the permissions granted to the app: the required ones must be present, and the app must have been re-authorized. The second concerns the access token, which must be current, meaning the refresh flow works. The third is whether the right app type and the right account context are in use.